Comparing two launch scripts for a wedding-seating planner, a new hire spots a mismatch: one points at the agent with a version number and the other does not. He suspects a typo. Both shapes are valid in Claude Managed Agents when creating a session with `POST https://api.anthropic.com/v1/sessions` and the beta header `managed-agents-2026-04-01`. The `agent` object can hold only `type` and `id`, or it can add `"version": 1`. Either way the agent must already exist. The two raw HTTP bodies below share the same `environment_id` and `async_tools` values; the first also sets a $25.00 cap, in cents.

```json
{
  "agent": { "type": "agent", "id": "agent_abc123" },
  "environment_id": "env_abc123",
  "async_tools": { "type": "enabled" },
  "budget": {
    "type": "limit",
    "max_list_cost": { "amount": "2500", "currency": "USD" }
  }
}
```

```json
{
  "agent": { "type": "agent", "id": "agent_abc123", "version": 1 },
  "environment_id": "env_abc123",
  "async_tools": { "type": "enabled" }
}
```